**Q: I got a toy agent running on the Claude API with a fake weather tool. I figure production needs a completely different architecture?**

The loop keeps the same shape: send messages with tools, run what Claude requests, return the results and stop on any stop reason other than `tool_use`. Take a compliance agent behind an auto-review endpoint. It reads a structural report, looks up the relevant building codes via a tool and writes risk findings to a database one by one as it works.

Compared with your demo, only the tools and plumbing change:

- Real tools replace the mock weather lookup.
- Results stream back to the UI as server-sent events.
- Findings are persisted to a risk-finding table.